Wrong numbers from Claude Sonnet 5.6 can trace back to message order. The risky pattern has two parts: a user question that wants nothing but the result of a calculation, followed immediately by instructions or reference material in a `role: "system"` entry. The remedy is to move that material into the user message itself, positioned before the question. This is a known limitation of mid-conversation system messages in the Claude Messages API, and it is stated specifically for Claude Sonnet 5.6.